**I told the search to stop early, and now two kept changes in my Claude API latency report have no removal test. Leave the cells blank, or buy another run?**

Do neither. The hand-over of a measured latency search lists, beneath each result, every kept change's share: how seconds, quality and cost per task move when that change alone is removed. For a change the search never got to remove, put in the ratio from its own measurement and label it as that, so nobody reads it as a removal share. Nothing more is billed merely to fill out the report.